**`{"type": "adaptive"}`: the accepted thinking type**

`{"type": "adaptive"}` is the only thinking type that current models such as Claude Sonnet 5.5 accept, according to the Claude Cookbook's extended thinking notebook. Under adaptive thinking, Claude Sonnet 5.5 decides how much to reason for each request, and this mode is also its default when `thinking` is omitted. The legacy form with `"type": "enabled"` and `budget_tokens` is not accepted. A Python example:

```python
import anthropic

client = anthropic.Anthropic()

client.messages.create(
    model="claude-sonnet-5-5",
    max_tokens=4000,
    thinking={"type": "adaptive"},
    messages=[{"role": "user", "content": "Explain quantum computing."}],
)
```